Booking software for veterinary clinics needs a helper for its Go codebase, and the developer has a label, a preferred model, a line of standing instructions and a tool list scribbled on a note. In Claude Platform's Managed Agents, those four items are fields of `anthropic.BetaAgentNewParams`, which the Go SDK passes to `client.Beta.Agents.New` to create an agent, the persistent definition that sessions later reference.

Each field has its own shape. `Name` is a plain string. `Model` is a struct that carries the model ID. `System`, the system prompt, is wrapped in `anthropic.String`. `Tools` is a slice of `anthropic.BetaAgentNewParamsToolUnion`.

```go
agent, err := client.Beta.Agents.New(ctx, anthropic.BetaAgentNewParams{
    Name:   "Coding Assistant",
    Model:  anthropic.BetaManagedAgentsModelConfigParams{ID: "claude-opus-5-6"},
    System: anthropic.String("You are a helpful coding assistant."),
    Tools: []anthropic.BetaAgentNewParamsToolUnion{{
        OfAgentToolset20260401: &anthropic.BetaManagedAgentsAgentToolset20260401Params{
            Configs: []anthropic.BetaManagedAgentsAgentToolConfigParamsUnion{
                {OfWebFetch: &anthropic.BetaManagedAgentsWebFetchToolConfigParams{Enabled: anthropic.Bool(false)}},
                {OfWebSearch: &anthropic.BetaManagedAgentsWebSearchToolConfigParams{Enabled: anthropic.Bool(false)}},
            },
        },
    }},
})
```

The tool entry adds the agent toolset with both web tools turned off.